In Anthropic's anthropics/healthcare repository, the procedure-coding skill sets a condition for CPT Category II codes, the ####F tracking codes used for quality measures. Claude is told to output one only when the clinical note shows that the measure was deliberately captured for reporting. The skill lists three forms that evidence can take: a quality-measure or health-maintenance section, measure-specific attestation language, or a structured screening result.